A paralegal supports an attorney who keeps several engagements open at once. She needs to find the review the attorney ran yesterday, and she asks whether notes from one engagement could have shaped the answer for another.

When matter workspaces are enabled and a matter is active, the use-case-triage skill in Anthropic's ai-governance-legal plugin (claude-for-legal repository) loads that matter's `matter.md` for matter-specific context and overrides. It writes outputs to the matter's folder, which is where she should look:

```
~/.claude/plugins/config/claude-for-legal/ai-governance-legal/matters/<matter-slug>/
```

On her second question, the skill tells Claude never to read another matter's files unless `Cross-matter context` is `on`. Unless that setting has been turned on, the instruction keeps the files of every other matter out of the triage.